**`GET /oncalls` in the PagerDuty REST API**

`GET /oncalls` returns current PagerDuty on-call assignments. It can be filtered by `user_ids[]`, `escalation_policy_ids[]`, `schedule_ids[]` and `since`/`until`, and the `earliest` parameter returns only the next on-call per policy. The pagerduty-api skill reference in Anthropic's claude-tag-plugins repository lists the fields of each result:

```
user, schedule, escalation_policy, escalation_level, start, end
```

The `schedule` field may be null, which happens for direct user targets, where an escalation policy points at a person instead of a schedule.